Ingrid administers the build machines at a shipping company. They already carry their own copies of Claude Code and Bun, and she wants a GitHub workflow to use those copies. She would also like Node.js dependencies cached, since her projects have lock files.

Three inputs of the Claude Code Base Action (`anthropics/claude-code-base-action`) handle these wishes. The `path_to_claude_code_executable` input points to a custom Claude Code executable. One detail matters when filling it in: a name without a slash is looked up on `PATH` only. The `path_to_bun_executable` input points to a custom Bun executable. Both path inputs default to an empty string.

Caching is controlled by `use_node_cache`, which enables Node.js dependency caching for projects with lock files. It defaults to `'false'`, so Ingrid has to turn it on herself.